**I've found the started and stopped events for the Claude Meetings assistant. Is there something for what happens in between, like actually joining or pausing?**

That is the job of `meeting_assistant_updated`, another activity type in the Compliance API's GET `/v1/compliance/activities` feed. It is recorded when the Claude Meetings assistant joined a meeting, did not join it, or left it, when it was asked to pause or resume, and when it was told whether to treat an external guest as a colleague in the meeting. The `action` field says which change occurred: `joined`, `join_failed`, `ended`, `paused`, `resumed`, `guest_trusted`, `guest_trust_removed` or `unspecified`. Each record also includes `actor` and `meeting_assistant_id`.